**How to clean up old Anthropic links in a repository that calls the Claude API**

A link checker may flag Anthropic URLs in README files and code comments. Two moves in 2025 explain those addresses. On September 16, 2025, Anthropic unified its developer offerings under the Claude brand. On November 19, 2025, it launched a new documentation platform next to the Claude Console.

**Step 1: map each old address to its successor.**

| Old name and address | Name and address from September 16, 2025 |
|---|---|
| Anthropic Console, console.anthropic.com | Claude Console, platform.claude.com |
| Anthropic Docs, docs.anthropic.com | Claude Docs, docs.claude.com |
| Anthropic Help Center, support.anthropic.com | Claude Help Center, support.claude.com |

**Step 2: move documentation links one step further.** The docs.claude.com address was replaced about two months later. The November 19 launch put the documentation at platform.claude.com/docs, side by side with the Claude Console, and docs.claude.com was set to redirect there. Point documentation links at platform.claude.com/docs.

**Step 3: update Console links.** The Claude Console was announced as available at both of its URLs until January 12, 2026, with console.anthropic.com redirecting automatically to platform.claude.com after that date. Writing the new address directly avoids the redirect.

**Step 4: keep the replacement away from working code.** The rebrand changed names and web addresses only. API endpoints, headers, environment variables and SDKs stayed the same, and existing integrations kept working with no changes. A blanket substitution of "anthropic" with "claude" across the repository would alter identifiers that never changed, so restrict the edit to the three sites in the table.